Overnight Savings, fixed-term accounts and savings plans at Scalable Capital each have matching tools that Claude can call. Two tools concern Overnight Savings: `get_overnight_summary` and `list_overnight_transactions`. Two concern fixed-term accounts: `get_fixed_term_account` and `list_fixed_term_accounts`. A fifth, `get_savings_plan_config`, relates to savings plans. These five savings tools are provided by the Scalable Capital plugin for Claude, found in the Claude marketplace on claude.com.